Checking a cron expression does not require waiting for the first run. Creating a scheduled deployment in Claude Managed Agents (beta) returns a deployment object with an `id` such as `depl_01xyz`, a `status` of `"active"`, a `paused_reason` of `null`, and a `schedule` that includes `last_run_at`. That same `schedule` carries future fire times like `"2026-05-09T00:00:00Z"`, and comparing them with your intent verifies the setup. The field holding them is `upcoming_runs_at`.